Once, over a single weekend, a gym chain will move ten years of membership billing into a new system. An agent is writing the conversion scripts, and a wrong mapping would mischarge members for months. The token bill for this job hardly registers beside that risk.

The Claude API's effort parameter sets the tradeoff between thoroughness and token efficiency, and `max` is the value to use when correctness matters more than cost:

```
output_config: {effort: "max"}
```

The developer applies it to the migration requests, after confirming that the chosen model supports it. The chain's everyday class-booking assistant has different priorities: `medium` is often a favorable balance, and lower effort brings fewer, more consolidated tool calls with less preamble and terser confirmations.